Lever selection for a Claude API workload follows the workload's shape, that is, where its wait is concentrated. A long prompt read again on every call points toward prompt caching, while many model calls in one loop point toward steps such as prefetching or moving work into code. Most levers will not qualify on a given workload. A short list with a reason beside each entry is the more useful result, and a developer's interest alone justifies adding or removing an entry.